**Walkthrough: how a Claude Managed Agents coordinator assembles one proposal**

The Claude Cookbook recipe "Multiagent: coordinate a specialist team", published May 3, 2026, builds a sales-proposal team on the Claude Managed Agents beta. It runs in Python after `pip install -qU "anthropic>=0.121.0" python-dotenv`, with a client from `anthropic.Anthropic()`. The team is declared in the coordinator's `multiagent` config, and the coordinator's system prompt lays out the following order.

1. The prospect's industry and size go to `prospect_researcher`, which searches the web for the segment's priorities, recent trends and pain points.
2. Once the researcher reports back, the industry, size and priorities go to `case_study_picker`. It answers through `send_to_parent`, the channel specialists use to report to the coordinator, in the shape its prompt dictates: `{"picks": [{"file": ..., "customer": ..., "why_relevant": ...}, ...]}`.
3. The seat count and usage tier go to `pricing_modeler`, which sends back an `options` list with a `year_one_total` for each option.
4. Before any drafting, the coordinator consults its advisor to check the picks and the pricing framing against the prospect's priorities.
5. The coordinator reads the product one-pager and writes the proposal. No specialist produces the final document.

Step 4 relies on a fourth entry in the `multiagent` roster, written `{"type": "advisor", "model": ...}`. An advisor is not an agent: it has no tools and cannot be spawned or messaged. The coordinator calls its advisor tool, the platform shows the named model the conversation so far, and the guidance returns into the same turn.

The recipe reads the agent model from `COOKBOOK_MODEL` and the advisor model from `COOKBOOK_ADVISOR_MODEL`. Both fall back to `claude-opus-5`, so by default the advisor and the agents run on the same model.